A prior-art search that returns nothing is the whole price of flagging an invention unnecessarily. Failing to flag one that deserved a filing cannot be undone, because the US one-year bar runs, the first public disclosure forfeits foreign rights, and a competitor may get its filing in first. That is the reasoning of the `invention-intake` skill in the ip-legal plugin of Anthropic's claude-for-legal repository, which names under-flagging a "one-way door" and tells Claude to keep to the two-way-door side.